Olumide maintains the order system for a small online shop. It lives on a private server, and he wants it to react when a payment clears or a new order arrives. He does not want to open that server to the public internet, and he wants a check on incoming messages before they reach it.

Those notifications are webhooks, messages that a provider sends when an event happens, and the receive-webhooks skill in the Ngrok Agent Skills plugin handles them. The plugin is listed in the Claude marketplace. The skill receives and verifies inbound webhooks from providers like Stripe, GitHub, Twilio, Slack or Shopify, then delivers them to a local or private service without exposing that service to the public internet. For Olumide, Stripe and Shopify events can be verified and passed to the order system while it stays private.